A courier dispatcher asks one thing about the updated Claude-based route-change assistant: how long will drivers wait at the curb? The developer's evaluation report offers only percentage improvements, which do not answer him.

In the build-eval workflow for Claude-powered apps, side-channel metrics, the speed, cost and token figures recorded beside quality, are reported as absolute numbers first. A line such as "19.8 s/turn, $0.031/call, 480 output tokens" leads, and a relative change such as "33% faster than baseline" follows it. The order matters because the absolute value is what people feel in production. A percentage standing alone hides whether the latency under discussion is 2 s or 20 s. The developer reorders the report so that seconds, dollars and tokens come first, and the dispatcher can judge the wait directly.